**Comparing the shells that `/scaffold-commerce-agent` can build**

The commerce-builder plugin's `/scaffold-commerce-agent` command wraps a shopping or merchant agent from `anthropics/commerce-agents` in one of several shells. They differ in how a turn's events reach the user.

| Shell or path | Behavior or starting point |
|---|---|
| Service | Writes its own routes; chat streams `AgentEvent`s through `to_sse` |
| Buffered | Returns one turn's events in one response, leaving out `ui_partial`; a channel posts it |
| Console | Prints every `ui` event as a labeled block |
| Scheduled | Follows `run_morning_digest.py` |
| Agent SDK | Uses the role's `make_options` |
| Managed Agents | Uses the role's `managed-agents/` directory and `scripts/deploy_managed_agent.sh` |

Besides chat, a service writes a session-start route that passes the principal to `SessionStore.start` (the line authentication replaces), memory routes through `install_memory_routes` in `demo_common/memory.py`, and, for a merchant agent, apply and discard routes modeled on `change_action`. It does not copy `storefront.py` or `merchant.py`, which mostly serve the demo web apps.

A UI renders the event stream. The file `examples/web-shared/protocol.ts` mirrors the event list in `commerce_common/streaming.py`, and `turn.ts` shows a `ui_partial` giving way to its final `ui`. Each component in the role's `PRESENTATION_COMPONENTS` (in `enrichment.py`) gets a card whose props are the payload model in `tools/presentation.py`, while `present_suggestions` appears as chips on the composer. Teams with no frontend can begin from the `examples/retail/` web apps over `examples/web-shared/`, after `npm ci` in `examples/`.

For time handling, the command says the session context should carry the user's IANA `timezone` or an aware `now`, since the example host's `datetime.now()` reads the server's clock.